A Brazilian researcher flying to Tokyo for Anthropic's conference realizes he does not know which number to dial if someone near him collapses. The Code with Claude Code of Conduct gives the numbers for each host city and says that anyone who experiences or witnesses a life-threatening emergency should contact local authorities immediately. In Japan (Tokyo) there are two numbers: 110 for police and 119 for ambulance and fire, so a medical collapse calls for 119. In the United States (San Francisco) the number is 911, and in the United Kingdom (London) it is 999. For situations in which someone is made to feel unsafe or unwelcome, the document directs people to conference staff, who are available at the registration desk at the main entrance throughout the conference.